A group direct message and a channel with a restricted runner pool have something in common when you try to remove them through the beta Claude Tag API for Claude Enterprise organizations: both stay. The first should be skipped. The second, like channels with certain other settings that an organization owner manages in claude.ai, needs an owner to remove it there. No organization is exempt, and Claude's on or off state changes nothing. Either case is reported as a `400` that carries no `error_code`.